# Troubleshooting: "I'm not sure my application is reaching the Claude API"

**Situation.** You have written code that is meant to call the Claude API, and you cannot tell whether the connection works.

**Approach.** Set the uncertainty aside and test the connection directly with a test request, meaning a request sent for the purpose of seeing whether the API answers successfully. Work through the questions below.

*Do you have a valid API key?*
The Claude API requires a valid API key for requests. A connectivity test is no exception. If you have no key yet, sign in to your Claude Console account, which is where keys for the Claude API are created.

*Have you actually sent a request with that key?*
Holding a key does not show that you are connected. The check consists of using the key to call the API, so make the test request and keep the response.

*Have you read the result?*
Determine whether the test request was successful. Useful evidence includes the response status code, the content of the response body, and any error messages that were produced. Your examination can cover any or all of these.

**Outcome.** A test request that you have confirmed as successful verifies your connection to the Claude API. If you have not yet looked at the status code, body or error messages, those are the places to turn to when judging whether the request went through.